**Q: My understanding is that every chart made in Task 4 of the initiating-coverage skill ends up in the report, not just a selection. Is that so?**

A: Yes. The `chart_index.txt` file written in Task 4 (Chart Generation) closes with a note saying that Task 5 will embed all charts created, 25 to 35 of them, throughout the report. The stated reason is visual density, at one chart every 200–300 words. The skill is part of the equity-research plugin in Anthropic's financial-services repository, and its `create_chart_index()` function writes the note with these lines:

```python
f.write("NOTE: Task 5 will embed ALL charts created (25-35) throughout\n")
f.write("the report for visual density (1 chart every 200-300 words).\n")
```

Any optional charts that were created are included in that total alongside the 25 required ones.